The provider block in an Anthropic Terraform provider configuration determines how you attach an encryption key to a workspace. What counts is the platform that block uses, such as the Claude API, Claude Platform on AWS, or Claude Models on Google Cloud (Anthropic managed). Where the key itself lives plays no part in choosing the procedure. On any of these platforms, Anthropic must be granted access to the key before you attach it.